**Which token id appears after a tunnel secret rotation**

Rotating the Cloudflare connector secret of an MCP (Model Context Protocol) tunnel issues a new token and invalidates the old one. In the Claude Compliance API activity feed, read through `GET /v1/compliance/activities`, the rotation is named `tunnel_token_rotated`. The id found in its `tunnel_token_id` field belongs to the new token, not to the one that was replaced. Anyone looking for the invalidated token's id will not find it in this entry.